Samir is building an agent with its own identity and wants it to follow only instructions that he wrote, with no built-in persona underneath.

The Claude Agent SDK accepts a custom string as the system prompt, the initial instruction set that shapes Claude's behavior throughout a conversation. The string replaces the default entirely. In TypeScript it goes in `systemPrompt`:

```typescript
const customPrompt = "You are a Python coding specialist.";
const options = { systemPrompt: customPrompt };
```

In Python it goes in `system_prompt`:

```python
from claude_agent_sdk import ClaudeAgentOptions

custom_prompt = "You are a Python coding specialist."
options = ClaudeAgentOptions(system_prompt=custom_prompt)
```

He passes the options to `query()`. The SDK sends only what Samir provides, so he is responsible for writing the tool guidance and safety instructions that his agent still needs. Had he wanted to keep Claude Code's prompt and add rules, the `claude_code` preset with `append` would fit instead.